**I want to warm the prompt cache by putting a request with zero output tokens into my Claude batch. Why does it get rejected?**

Every request in a Message Batch must set `max_tokens` to at least `1`. The value `max_tokens: 0` is the cache pre-warming technique, which writes a cache entry ahead of a follow-up request, and Claude's Message Batches API returns a validation error when a batched request includes it.

Timing explains the rule. Batches are processed asynchronously, so an ephemeral cache entry written during batch processing would likely expire before the follow-up request runs. To get the request accepted in a batch, raise `max_tokens` to `1` or more.